**Can I use my normal 1-second starting backoff on the Compliance API 503 about session tags?**

Only if the wait is no shorter than `retry-after`. The local session endpoints return this body with type `overloaded_error` when the API cannot read a session's tags:

```text
The tags of one or more sessions can't be read right now. Try again after the number of seconds in the `Retry-After` header.
```

Exponential backoff is the right approach, but the header sets a floor: wait at least the number of seconds given in `retry-after` before you resend. If your computed delay is shorter, use the header's value. Keep the `page` cursor unchanged on the retry. Should the error show up again across runs, send the `request-id` response header to your Anthropic representative.